**Does Zero Data Retention carry over if I move my agent to Claude Managed Agents? And how long do the conversations stick around?**

In general it does not. Claude Managed Agents (beta) is not eligible for Zero Data Retention (ZDR). There is one exception: self-hosted Managed Agents under Legacy ZDR.

As for how long conversations last, a Managed Agents session is a stateful resource, meaning that the conversation history is stored server-side instead of in an array that your code sends with each request. A session's transcript persists until you delete it. If you want a transcript gone, deleting it is a step you take yourself.